**Best practices for instructions in Anthropic's skills guide**

"The Complete Guide to Building Skills for Claude", from Anthropic, names four best practices for the instructions written in a skill's SKILL.md file:

1. Be specific and actionable.
2. Include error handling.
3. Reference bundled resources clearly.
4. Use progressive disclosure.

Bundled resources are files packaged in the skill folder, such as documentation in `references/`. Progressive disclosure here means keeping SKILL.md to core instructions and linking to more detailed material.